**Q: Say I leave a review on a pull request. Could PR Steward dismiss it, and if so, how do I prevent that?**

It could, because Anthropic's service doesn't block the request. PR Steward is the agent that works on your team's open GitHub pull requests. In an Anthropic-hosted environment, the service refuses a session's request to approve a pull request, but dismissing a review is among the requests it allows. The limit has to come from GitHub's branch rules. In a classic branch protection rule, for example, the **Restrict who can dismiss pull request reviews** setting limits who can dismiss a review. Branch rules only work on the branches that have them, so check that the relevant branch is covered.